Finance analyst Hana adds up every employee's row from the Claude API's per-user token report and worries that it undercounts what her engineering teams run through Claude, especially automated code reviews and Claude answering in Slack channels.

The gap is by design. `GET /v1/organizations/analytics/user_usage_report` includes only usage attributed to a user account. Code Review usage and Claude Tag (Claude in Slack) usage in Slack channels have no user account, so they are left out. Claude Tag one-to-one direct messages are included, with product `claude-tag`, but only for members who have connected a Claude account.

To see all usage by product, she calls the other report:

```http
GET /v1/organizations/analytics/usage_report?group_by[]=product
```

The per-user endpoint is a legacy report for organizations on a Claude Enterprise plan and requires an API key with the `read:analytics` scope.